**Q: My team keeps sorting tasks into "AI can do this" and "AI can't do this." Is there a better way to think about it?**

Place each task on a continuum instead of in one of two boxes. Claude Academy's AI Capabilities and Limitations course teaches a Next Token Prediction continuum, named for the way generative AI writes word by word based on what tends to follow what. One end is the well-worn path: familiar patterns that the model has seen many times, such as summarizing, reformatting or explaining a common concept. The other end is novel territory, where the model's limitations show. Go through your task list and ask which items sit mostly near the familiar end, and which push into specifics that need verification.